Three different remedies cover the lowest failure codes that a meeting join can return in the Zoom Windows Meeting SDK, according to the Zoom plugin's troubleshooting guide. Contacting Zoom support is the step for a multi-media router error, which is code 3, `MEETING_FAIL_MMR_ERR`. Trying the join again answers a failed reconnection, reported as code 2, `MEETING_FAIL_RECONNECT_ERR`. Checking the internet connection applies to a network error, code 1, named `MEETING_FAIL_NETWORK_ERR`. A result of 0 is no failure at all: it is `MEETING_SUCCESS`.